"Connected" and "Authenticated (mTLS transport)" are the two messages to expect once the Dockerized NVIDIA OpenShell gateway of Anthropic's openshell-policy quickstart is up. Reaching them starts with a step on the machine itself that builds the `.venv` for `make apply` and a gRPC client shared with the ops container, the tools container beside the gateway. That step is `make dev`, followed in order by `make ops-image`, `make pki` and `make gateway-up`. The command that prints the messages comes last:

```sh
scripts/ops openshell status   # "Connected", "Authenticated (mTLS transport)"
```